When an agent job is too large for Claude to finish in one context window, the work splits into two phases: laying groundwork and then iterating. Groundwork means tests and setup scripts, while iteration means working through a todo-list in each subsequent window. Because the two phases ask for different things, Anthropic recommends writing a separate prompt for the very first context window instead of sending the same instructions every time.